Lower cost and higher accuracy arrived together in one Anthropic test on Claude Opus 5: correct resolutions went up to 97% from 92%, while each ticket cost 14% less. The improvement in accuracy carries a 95% confidence interval running from 3 points to 8. The model stayed the same, and so did the 44 support tickets. What changed was the system prompt, which had legacy patterns from the Claude Opus 4.8 era taken out. That cleanup is called a prompt audit.